**Q: Uploaded a file and streamed a reply with debug logging on. Neither payload shows up in the output. Did I misconfigure something?**

Those gaps are expected. At the `'debug'` level, the Anthropic TypeScript SDK logs HTTP requests and responses with headers and most bodies, but it leaves out three kinds of body:

* **File uploads and downloads.** The body from your upload isn't logged.
* **Streamed responses.** The one exception is an event that the SDK can't parse.
* **Error responses that the SDK retries.** If an attempt gets an error response and the SDK tries again, the body of that error response isn't written.

`'debug'` is already the most verbose of the SDK's log levels, so no higher `logLevel` or `ANTHROPIC_LOG` value brings these bodies back.